The Video SDK macOS runbook in the partner-built Zoom plugin for Claude carries a warning about naming: "SDK/API names can drift by version." Because a name that was correct for one version of Zoom's Video SDK may differ in another, the runbook tells developers to validate current names against the docs or the raw docs before release. It points to official Zoom documentation and to raw copies under `tools/zoom-crawler/raw-docs/`.